Six Claude API capabilities on `/v1/messages` share a double "Yes" in Anthropic's feature eligibility table: standard Messages API calls, the 1M token context window, fine-grained tool streaming, the bash tool (`bash`), the text editor tool (`text_editor`) and the memory tool (`memory`). Each is eligible for zero data retention, under both Legacy ZDR and Enterprise Frontier Safeguards (EFS ZDR, in beta), and each is also eligible for HIPAA readiness.